**Tool call events that can carry `ask`**

`agent.custom_tool_use`, `agent.mcp_tool_use`, and `agent.tool_use` are the Claude Managed Agents (beta) events that can need your confirmation. Any of them does when its `evaluated_permission` value is `ask`. Treat the arrival of such an event as the time to respond. When the agent has workflow runs open, or the session has async tools, the call can sit waiting while the session status is still `running`. A client that holds its answer until `session.status_idle` would leave that call unanswered in the meantime.